**Q: `openssl verify` says OK for my Claude Enterprise MCP tunnel server certificate. Does that prove the tunnel will accept it?**

It doesn't prove that alone. The OpenSSL checks compare only local files, so they can't tell whether your certificate authority (CA) is active on the MCP tunnel. Confirm that first: print the SHA-256 fingerprint of `ca.crt`, and have an Owner find it under **Certificates** on the tunnel's page in claude.ai. You may skip this only if you added the CA earlier in the same task.

If the CA isn't active, the fix depends on the cause:

* A CA that was never added needs to be added to the tunnel.
* A CA that was revoked or has expired needs to be replaced.